**For screenshots of a web app from a Managed Agents cloud sandbox, do I need to tell Playwright where the browser lives?**

No configuration is needed. Cloud sandboxes in Claude Managed Agents (beta) include Playwright, the browser automation library, for both Python and Node.js, together with Chromium at `/opt/pw-browsers/chromium`. The sandbox sets the environment variable `PLAYWRIGHT_BROWSERS_PATH` to `/opt/pw-browsers`, and the pre-installed Playwright packages use it to locate Chromium.

Two details are worth knowing. The Python package is installed for the `python3` interpreter (Python 3.11), so run Python Playwright scripts with that command. Chromium itself is not on `PATH`, so its name alone won't launch it from a shell. Stick with the pre-installed packages, since another Playwright version would look for a browser build that isn't present.